Travel agents using a booking assistant see airport codes in a pick-one prompt and ask for city names. The developer of the Model Context Protocol (MCP) server still needs the code as the value.

A titled single-select enum pairs each value with a display name. In the meta-schema proposed by MCP SEP-1330 (created 2025-08-11), `TitledSingleSelectEnumSchema` requires `type` (constant `"string"`) and `anyOf`, allows optional string `title` and `description`, and sets `additionalProperties: false`. A schema matching that definition looks like this:

```json
{
  "type": "string",
  "title": "Departure airport",
  "anyOf": [
    { "const": "LIS", "title": "Lisbon" },
    { "const": "OPO", "title": "Porto" }
  ]
}
```

The proposal is not uniform on the keyword: its own titled single-select example lists the options under `oneOf`, while the meta-schema requires `anyOf`. SEP-1330 is a Final, historical record, so she takes the keyword from the current MCP specification, which is authoritative.